From February 16, 2027, a Claude Desktop user on an LLM gateway may find that an Auto mode action pauses for their approval or never runs. That is the outcome when the action required a review and didn't get one. Claude Code's built-in safety check has ended by then and can no longer step in, so Auto mode relies on the review from the model provider behind the gateway. Nothing changes for sessions in which the provider's verdicts, its per-action decisions, come through.